Questions the rulebook leaves open are made searchable during translation in the Claude Code Migration Kit: wherever the rules give no answer, the code is tagged with a greppable marker like `TODO(port)`. Each translated file also ends with a status trailer. Both are the job of the agent assigned to that single file, working from the same rulebook that all agents in Step 3 read. The kit's translation kickoff prompt calls this agent the implementer.